The Case bucket of a workspace is where to look when the Safety Cases API (beta) can't read a flagged message that was sent with a user profile. That happens with access tokens on Claude Platform, and with every read on Claude Platform on AWS and Claude Models on Google Cloud (Anthropic managed). The message's Transcript file in the bucket serves as the alternative. A workspace without a Case bucket doesn't have this option.